**Q: I keep hearing the name Claude Duet. What is it, and does it stop working when I close the app?**

Claude Duet is Anthropic's proactive agent, software that does work for you rather than only answering questions. It keeps going after you close the app, because it runs continuously. To do its work it uses a cloud-based computer, or your own computer if you allow that. It can use all the apps and services you have chosen to connect to Claude. While you are away, it can read your inbox, draft replies, book things and run routines. Anthropic says its own team runs Claude Duet on their own accounts and uses it for work every day.